What goes into git once a Claude app has a working eval? The script that runs the app on each case goes in, as do the input examples and the grader that scores outputs. The fourth item is the directory `.claude/hillclimb/<flow>/`, with its `traces/` folder of transcripts left out. That set is the recommended commit in `/claude-api build-eval`, the claude-api skill's eval-building workflow. Adding `traces/` to it gives the alternative named "Commit the eval and transcripts", meant for transcripts that count as evidence.